**When did Claude Code get hooks, and when did subagent stops become a separate event?**

*Tracing some old hook configs. Which release introduced hooks, and since when has `SubagentStop` existed apart from `Stop`?*

Hooks shipped in Claude Code 1.0.38 on June 30, 2025. The separation followed within days: version 1.0.41, dated July 3, 2025, split Stop hook triggering into two events, `Stop` and `SubagentStop`.

That same 1.0.41 release made two other hook changes worth knowing when you read early configurations. It enabled an optional timeout that can be configured for each hook command individually, and it added a `hook_event_name` field to the input that a hook receives. A config or script that relies on `SubagentStop`, per-command timeouts or `hook_event_name` therefore dates from 1.0.41 or later.